**Strange one: my prompt is identical, but whenever my code drops from Claude fast mode to normal speed the cache doesn't hit. Bug?**

It is expected behavior. Claude's prompt cache stores prompt prefixes for reuse, and requests at different speeds do not share those cached prefixes. A prefix cached by a request sent with `speed: "fast"` isn't available to a standard-speed request, even when the prompt text matches exactly. Falling back from fast to standard speed therefore results in a cache miss.

Weigh that against the alternative when a fast request hits a `429`. The Anthropic SDK's automatic retry keeps the request at fast speed, and the `retry-after` delay for fast mode rate limits is typically short.